**How many CRM endpoints does Zoom Revenue Accelerator have, and do any of them have old versions I should avoid?**

The Revenue Accelerator API reference in the partner-built Zoom plugin of anthropics/knowledge-work-plugins lists 12 operations under the CRM tag. A tag is the reference's grouping of related endpoints. All 12 share the path prefix `/zra/crm/` and sit on the base URL `https://api.zoom.us/v2`, so the accounts endpoint, for example, is:

```
GET https://api.zoom.us/v2/zra/crm/accounts
```

None of the 12 is marked deprecated. That sets CRM apart from tags such as Deals and Conversations, where the same reference lists `/iq/` operations marked Deprecated beside their `/zra/` counterparts.